# Decision guide: choosing a Claude Code hook for compaction or model changes

Claude Code hooks run automatically at lifecycle events. Compaction (summarizing the conversation) and model switching each have an event before the change and an event after it.

| You want to | Use |
| :- | :- |
| Steer what the compaction summary covers | `PreCompact` |
| Log the finished summary or update external state | `PostCompact` |
| Block, confirm or show the cost of a requested model switch | `PreModelSwitch` |
| Notice a switch Claude Code made on its own | `PostModelSwitch` |

**Steering a summary.** Print instructions from a PreCompact hook and exit 0 without blocking. Claude Code takes that stdout as instructions for the summary. The limit is per hook: stay below 10,000 characters, or the output is cut at the cap with a marker appended.

**Reacting to a summary.** PostCompact fires after the compact operation completes. It offers no decision control, and its `systemMessage` and `continue` fields are discarded, so use it for side effects. Its matcher values are those of PreCompact. Choose `manual` to run after `/compact`. Choose `auto` to run after auto-compact, which happens when the conversation reaches the auto-compact window, and after idle compaction.

**Guarding a model switch.** PreModelSwitch fires before Claude Code applies a switch that the user or a client asked for. It is available in Claude Code v2.1.251 or later.

**Watching switches nobody requested.** An automatic model fallback doesn't trigger PreModelSwitch, and neither does restoring the model when you resume a session. Those changes are delivered to PostModelSwitch alone, so a PreModelSwitch hook can't stop them.